Audio, video, chat, share, recording and transcription are among the areas served by helpers in the React Native wrapper for Zoom Video SDK, and that list is not complete. The wrapper is accordingly labeled "helper-heavy", and the SDK's architecture is summed up as a provider + helper model. Both descriptions come from zoom-video-sdk-react-native, a skill in the Zoom plugin of the anthropics/knowledge-work-plugins repository.